**We sync Claude compliance activities with `order=asc` and always resume from the saved `last_id`. That should catch everything, shouldn't it?**

Not on its own. Activities served by the Compliance API's `GET /v1/compliance/activities` become queryable only after a short asynchronous ingestion delay. An activity can therefore appear after your cursor has already passed its timestamp, and an `asc` sync that resumes with `after_id` will skip that late row.

If your consumer needs at-least-once delivery, add a periodic second pass. Re-poll an overlap window by setting `created_at.gte` to a time somewhat earlier than your latest synced activity, so recent history is read again. That pass returns records you already hold, so deduplicate them by the activity's `id` before storing.